"Building AI-native across industries with NTT, Mizuho and Mercari", a session at Code with Claude, had three speakers: Carlos Donderis of Mercari, Takashi Ebihara of NTT Inc and Tatsuto Fujii of Mizuho Financial Group, Inc. The agenda scheduled it for 10:00–10:30 on the Founder stage, following the community general session given by Boris Cherny of Anthropic on that stage at 09:30–09:45.